**`fallback_credit_token`**

`fallback_credit_token` is a field in the `stop_details` object of a Claude Fable 5 classifier block, the refusal returned when a safety check stops a request. It is included when server-side fallback, the API's own automatic retry, is not in use. The token is used to bill the request to the fallback model as a cache read. The Claude Cookbook fallback guide defines the related beta in Python as follows:

```python
FALLBACK_CREDIT_BETA = "fallback-credit-2026-06-01"
```